**Q: As an admin, I'd like to see what Code Review cost us for each pull request last month. Is there an export for that?**

There is. Claude Code 2.1.353 (December 18, 2026) added a "Pull request" choice to the cost CSV in Code Review admin settings. Choose the dates that you want, in your case last month, and pick "Pull request". The CSV file then has one row for each pull request that was reviewed in those dates. Each row gives the pull request's review count and its cost, so you can see both how often it was reviewed and how much was spent on it.